The Compliance API's authentication check runs ahead of its rate limiter. A request with a missing key, an unrecognized key, or a Claude API key in place of a Compliance Access Key or Admin API key is rejected there and costs no quota. The scope check comes later: a valid key without the endpoint's required scope spends one quota unit and then receives a 403. The Security posture endpoint reverses that order and checks scope before the rate limit, so its scope 403 is free.